`client.messages.stream(...)` in the Anthropic Python SDK is what the Claude Cookbook's speculative prompt caching recipe uses to measure time to first token. It loops over `stream.text_stream` until the first non-empty text arrives, records the elapsed time and breaks. `await stream.get_final_message()` then returns the full response with its usage statistics. In the code, `full_message` is the user message being sent.

```python
import time
from anthropic import AsyncAnthropic

client = AsyncAnthropic()
start_time = time.time()
first_token_time = None
async with client.messages.stream(
    messages=[full_message],
    model="claude-sonnet-5-5",
    max_tokens=4096,
) as stream:
    async for text in stream.text_stream:
        if first_token_time is None and text.strip():
            first_token_time = time.time() - start_time
            break
    response = await stream.get_final_message()
```